**Q: I've used file checkpointing in the Python Agent SDK and I'm porting my agent to TypeScript. I assume I can reuse `enable_file_checkpointing` and `extra_args` as they are?**

A: No, the TypeScript Claude Agent SDK uses camelCase names: `enableFileCheckpointing`, `permissionMode` and `extraArgs`, with `null` where Python has `None`. You pass them as the `options` of `query()`, imported from `@anthropic-ai/claude-agent-sdk`:

```typescript
import { query } from "@anthropic-ai/claude-agent-sdk";

const opts = {
  enableFileCheckpointing: true,
  permissionMode: "acceptEdits" as const,
  extraArgs: { "replay-user-messages": null }
};

const response = query({
  prompt: "Add doc comments to utils.ts",
  options: opts
});
```

`enableFileCheckpointing: true` tracks changes made through the Write, Edit and NotebookEdit tools so you can restore files with `rewindFiles()`. `"acceptEdits"` accepts file edits without a prompt, and `replay-user-messages` delivers the user message UUIDs that serve as restore points. If these options aren't recognized, you may be on an older version; update with `npm install @anthropic-ai/claude-agent-sdk@latest`.